**Letting Claude read files without pasting them**

Pasting spreadsheet rows or contract text into a chat is unnecessary when Claude can read the files itself. That happens when you launch the task from the Claude Desktop app and leave the app open, because the app is Claude's route to your local files. Processing of those files takes place on Anthropic's servers. This is how local file access works in Cowork, the workspace in Claude.